Lookups in an interlibrary-loan assistant return long catalog records, and its developer wants old ones dropped once a prompt passes about 40,000 tokens. With trimming switched on and no options set, nothing happens at that size.

The setting to change is `trigger`, an option of tool result clearing (`clear_tool_uses_20250919`) in the Claude API's context editing beta. It defines when the strategy activates: clearing starts once the prompt exceeds the threshold. Leaving `trigger` out means 100,000 input tokens, which explains the silence. In the Python SDK:

```python
response = client.beta.messages.create(
    model="claude-opus-5-6",
    max_tokens=4096,
    messages=messages,
    tools=tools,
    betas=["context-management-2025-06-27"],
    context_management={
        "edits": [
            {
                "type": "clear_tool_uses_20250919",
                "trigger": {"type": "input_tokens", "value": 40000},
            }
        ]
    },
)
```

The threshold has two possible units. It can be given in `input_tokens`, as above, or in `tool_uses`, which would suit a developer who thinks in number of lookups rather than prompt size.